# Incident review: a 40-cent cap and a wrong path

**System.** An illustrative dependency-audit job on Claude Managed Agents (beta, header `anthropic-beta: managed-agents-2026-04-01`). The job's agent was created once with CreateAgent. Each run calls CreateSession with the two required fields, `agent` and `environment_id`, which refer to that agent and to an existing environment. The run also mounts a GitHub repository and sets a spending cap.

**Finding 1: the cap was a hundredth of the intended amount.** The job meant to allow $40 and sent `"amount": "40"`. In a session `budget`, `amount` is an integer string in cents, so the cap was $0.40. By the same rule `"500"` is $5 and `"2500"` is $25. The correct value for $40 is `"4000"`, and `USD` is the only currency. A budget can be changed or removed later through a session update, but it cannot be added to a session created without one.

**Finding 2: the prompt named a directory that was not the mount point.** The agent's instructions referred to `/workspace/repo`, but the request left out `mount_path`. Without that optional field, a `github_repository` resource lands at `/workspace/<repo-name>`, which for this repository was `/workspace/billing-api`.

**Corrected CreateSession body:**

```json
{
  "agent": "agent_abc123",
  "environment_id": "env_abc123",
  "resources": [
    {
      "type": "github_repository",
      "url": "https://github.com/owner/billing-api",
      "authorization_token": "ghp_...",
      "mount_path": "/workspace/repo",
      "checkout": { "type": "branch", "name": "main" }
    }
  ],
  "budget": {
    "type": "limit",
    "max_list_cost": { "amount": "4000", "currency": "USD" }
  }
}
```

**What was already right.** The resource carried both mandatory fields, `url` and `authorization_token`. The `checkout` object is optional, and omitting it selects the repository's default branch.

**Actions.** The job now converts dollars to cents in one helper function and always sets `mount_path` explicitly.